**Q: Someone sent me a `.mcpb` file. How do I load it into Claude?**

That file is a desktop extension, a local MCP server packaged with MCPB (MCP Bundles), and you install it in the Claude desktop app while signed in to claude.ai.

1. Go to **Settings > Desktop app** and select **Manage** next to **Extensions**. If your **Settings** menu has an **Extensions** row, select that row instead.
2. Drag the `.mcpb` file onto the page, and Claude opens a preview of the extension.
3. Select **Install**, then confirm.

Afterward the extension shows up in the list on the **Extensions** page. Your organization can limit which extensions you may install or turn them off entirely, in which case **Extensions** is missing from settings.